# Design note: handling responses when provisioning federation rules

Our provisioning script creates federation rules through the Claude API's beta Create Federation Rule endpoint, `POST /v1/organizations/federation_rules`. Each rule lets a verified JWT from an external OIDC issuer be exchanged for an OAuth access token that acts as a service account. This note sets out how the script treats the outcomes of that call.

**Success.** A created rule is returned with HTTP 200 as an object of `"type": "federation_rule"`. The script stores `id` as the handle for the rule. It then compares `name`, `issuer_id`, `match`, `target` and `oauth_scope` with what it sent, and logs `issuer_name`, `description` and `token_lifetime_seconds`. The lifetime defaults to 3600 when the request omits it. For workspace enablement the script reads `applies_to_all_workspaces` first and then `workspace_ids`, treating `workspace_id` as the legacy binding. It ignores `attributes`, which is not yet supported. The change log records `created_at`, `updated_at` and `archived_at` along with their `*_by_actor_id` fields.

**Endpoint-specific failure.** The endpoint's own error codes are carried in the response body at `error.details.error_code`. The one defined for rule creation is `sandbox_egress_restricted`, returned with HTTP status 403. The script branches on that field. With the body saved to `response.json`, it extracts the code like this:

```bash
jq -r '.error.details.error_code' response.json
```

**Everything else.** Any method of the API can return the general HTTP errors, and this endpoint is no exception. The script therefore keeps a fallback branch that reports the status and the full body whenever the code is not `sandbox_egress_restricted`.